**Why won't my Managed Agents environment delete? The Go call compiles and the ID is right.**

Check whether any session still references it. A Managed Agents environment that sessions reference cannot be deleted, and `client.Beta.Environments.Delete` in the Anthropic Go SDK works only if no sessions reference the environment. Sessions have their own removal call, `client.Beta.Sessions.Delete`. If you want to keep the sessions, `client.Beta.Environments.Archive` is the alternative: it makes the environment read-only and existing sessions continue. Handle the error from the delete call so that a refusal is visible.

```go
_, err = client.Beta.Environments.Delete(ctx, environment.ID, anthropic.BetaEnvironmentDeleteParams{})
if err != nil {
    panic(err)
}
```